The Finance plugin for Claude Cowork streamlines finance and accounting workflows. Its range runs from journal entries and reconciliation to financial statements and variance analysis. The plugin is meant to speed up three kinds of work: audit prep, month-end close and keeping the books clean. Its skills include `/financial-statements` and `/variance-analysis`.